A developer running a Rust news-digest bot reads its request logs and finds two puzzles. One failed Claude call with a server error status was never repeated, and the pauses between repeated calls vary in length.

Response headers can explain both in the Anthropic Rust SDK (beta). When a response carries an `x-should-retry` header, with the value `true` or `false`, the SDK obeys that header instead of the status code. A 5xx response is normally retried, but one marked `x-should-retry: false` is not.

The pause has its own rule. Between attempts, the SDK waits as long as the `retry-after` header says. Otherwise it uses a short exponential backoff, meaning waits that grow from one attempt to the next. The bot needs no code of its own to read these two headers for the SDK's automatic retries.